Luis, who owns a small cleaning service, has just had a conversation with an AI assistant about his business. It was interesting, but he is about to close the window without drawing any conclusions, and he suspects that he will forget it by next week.

The first lesson of the Claude Academy course "AI Fluency for small businesses" ends with a reflection that gives owners like Luis three questions to work through. The first is whether the AI conversation surfaced anything new about the business. The second asks which parts of operations stand to benefit most from AI collaboration. The third asks what values or standards should guide how AI is used in the business. Luis can answer each one for his cleaning service before moving to the next lesson, which teaches the 4D Framework of Delegation, Description, Discernment and Diligence.